**Choosing the moment a Claude conversation is summarized**

A tutoring app might want a summary only at the end of each lesson. Replacing earlier messages with Claude's summary at the application's request is on-demand compaction in the Messages API. If the lesson should continue on its complete history until the summary arrives and is swapped in, that is background compaction. An app that prefers the API to act by itself, summarizing older context within the request at a token threshold, uses threshold compaction.